Conflicting instructions are a risk Anthropic warns about when Model Context Protocol (MCP) servers, which connect Claude to external tools, are combined with skills, which teach Claude how to use those tools. Its December 19, 2025 article gives an example: if the MCP server says to return JSON and the skill says to format as markdown tables, Claude has to guess which one is right. Anthropic advises letting MCP handle connectivity and letting skills handle presentation, sequencing and workflow logic.